**An easy cut in a bloated Claude API system prompt**

While trimming a system prompt for the Claude API, look for a block such as "You have a search tool, an order lookup tool and a refund tool, and here is what each does." That block can go. The model receives the tool definitions regardless, because the schemas are rendered as part of every request that declares them. Repeating them in prose makes the prompt prefix longer and raises input tokens. This pattern is called a tool recap, and the recommended treatment is deletion.